A university's admin has two brands to roll out, one for everyday material and one for events, and wants the everyday one to be the default for designs and decks. In Claude Desktop on third-party (3P), both are organization design systems: brand folders packaged as plugins in a marketplace.

She lists each one as `plugin@marketplace`, taking both names from marketplace.json. With a marketplace named `acme-brands` and plugins named `acme-design-system` and `acme-events`, the list reads:

```text
acme-design-system@acme-brands
acme-events@acme-brands
```

Order decides the default: whichever design system comes first becomes the organization's default, so the everyday brand goes at the top. The list belongs in the **Design systems** row of the Enterprise Admin Console, or in `artifactsDesignSystemPlugins` in MDM or on a bootstrap server.